Threat modelling input is part of the work of the Model Context Protocol (MCP) Authorization Interest Group. The group catalogues authorization-related attack surfaces, such as token confusion, confused-deputy, audience mismatch, and redirect handling, to inform MCP's Security Best Practices documentation. Some risks sit at its boundary with the Security IG (Interest Group): token-audience confusion, issuer validation, and account-linking risks.